**Okay, so my handler has matched an email. What can it actually do with it? Can it label things, star them, ping me?**

All three. In the Claude Agent SDK email-agent demo, a listener's TypeScript handler receives a `ListenerContext` object as its second argument, with these methods:

- `notify(message, options)` shows a notification to the user.
- `archiveEmail(emailId)` archives an email.
- `starEmail(emailId)` and `unstarEmail(emailId)` add or remove a star.
- `markAsRead(emailId)` and `markAsUnread(emailId)` change the read state.
- `addLabel(emailId, label)` and `removeLabel(emailId, label)` manage Gmail labels.
- `callAgent<T>(options)` calls Claude with a prompt and returns a structured response.

For `emailId`, the demo's examples pass `email.messageId`:

```typescript
await context.starEmail(email.messageId);
```

Use the acting methods with care, since actions such as archiving and starring are permanent.